**Q: Is anthropics/claude-plugins-community still the place to get community plugins?**

No. The GitHub repository anthropics/claude-plugins-community is deprecated. It holds community-contributed plugins for two Anthropic products, Claude Cowork and Claude Code, but a warning at the top of its README reads: "This repository is deprecated. It will be archived and then deleted." Archiving comes first and deletion follows, so the repository is not a lasting home for these plugins. The same warning points people to claude.ai/plugins to find plugins instead.